**Airmail MCP: which tools act on messages?**

The Airmail MCP server, which connects Claude to the Airmail email client for macOS, includes these message-handling tools in its Claude marketplace listing:

```
mark_messages
archive_messages
trash_messages
move_messages
copy_messages
snooze_messages
delete_messages
add_to_list
empty_folder
refresh_inbox
```

Seven of the ten names end in `_messages`, covering marking, archiving, trashing, moving, copying, snoozing and deleting. Trashing and deleting appear as two separate tools, `trash_messages` and `delete_messages`. The remaining three are named for a list, a folder and the inbox: `add_to_list`, `empty_folder` and `refresh_inbox`.